On a Sunday evening in California, a wine-subscription company's admin sees a security sign-off lapse although its end date is Monday. The team's tool had assumed sign-offs last through the end date in local time. In the Security posture results of Claude Platform's Compliance API, an attestation (a sign-off on a control) is not in effect from 00:00 UTC on its end date, which on the US West Coast is still the previous day.

The response from `GET /v1/compliance/organizations/{organization_id}/security_posture` carries no end date at all, only `attested_at` for when the attestation was made. The `state` field therefore decides validity: `review_due` signals that the end date has come, unless `check_passing` or `setting_changed` also applies and is given instead. To show the date itself, the tool reads `review_date` from the attestation activity, which holds an end date that was saved.